**Running a self-hosted Claude Code runner without a container**

Sessions from two runners can end up working in one checkout simultaneously when the runners point at the same `--base-dir` on a single filesystem, since cloned repositories there are shared. This can happen at `--capacity 1` when no `checkout` lifecycle hook is in use. An uncontainerized runner in a Claude Code self-hosted environment (public beta, Team and Enterprise plans) should therefore be the only runner on its host, and multiple runners call for a container each. To cap the lone runner's memory under systemd, set `MemoryMax` on its unit.